**Can a session use this repository? A decision guide for self-hosted Claude Managed Agents**

Before you attach a repository to a session on a self-hosted Claude Managed Agents server, work through these checks in order.

1. **Does the URL consist of one owner and one repository name?** If the project lives in a GitLab subgroup, the URL has extra levels and the repository can't be used.
2. **Does the workflow depend on SSH or Git LFS?** The server supports neither.
3. **Has the repository been renamed?** Give the current URL. The server refuses redirects, including the one that a Git host serves for an old name.
4. **How does the host take tokens?** It has to accept HTTP Basic authentication with the username `x-access-token` and the token as the password.
5. **Is the exact host in `git.allowed_hostnames`?** This setting (`CMA_GIT__ALLOWED_HOSTNAMES`) has no default, and a server without it accepts no repositories. Listing `example.com` does nothing for `git.example.com`, and wildcards aren't available. A bare hostname allows port 443, so a host that serves Git on 8443 is written `git.example.com:8443`.
6. **Does the name resolve to a private address?** Then it also belongs in `git.private_hostnames`, without the port: `git.example.com`. This setting exists only in the settings file and has no environment variable. For hostnames that it leaves out, the server connects to public addresses only.

A miss at step 5 produces a `400` whose message states that the URL must be on `github.com`. The wording stays the same when your list holds other hosts, so read it as "this host isn't listed" and compare the URL's hostname and port with your entries.